A category manager at a grocery supplier keeps her shelf, sales and shopper numbers in Vazen, and she would like to ask questions about them in ordinary sentences while she works in Claude. She wonders whether anything exists for that.

Ask Vazen is the plugin that matches her need. It is listed in the Claude marketplace at claude.com/marketplace/plugins/ask-vazen, where it is described as "Conversational analytics on your Vazen retail data: shelf, sales and shopper data." The description names the three kinds of data she holds, and it applies to the user's own Vazen retail data. To get it, she opens that marketplace page and uses the "Add to Claude" link, which opens in a new tab.